The quote-build skill of Claude for Manufacturing withholds both the job-quantity total and the unit price for as long as a required rate is unset. Neither may be produced from standard cost or from price history. The skill describes standard cost times the quantity, and last year's sell price times the quantity, as "a price arrived at by a side door", and notes that once either is on the page it becomes the number that gets quoted. A request for "just a ballpark" is declined in the same way.